After a Claude Code update, the nightly job that Hana maintains starts turning red. It calls `claude -p` in auto mode to tidy a repository, and on some nights the run now exits with code 1.

One possible cause is a change in Claude Code 2.1.337, released December 4, 2026. Auto mode runs a safety check on Claude's actions. That release changed `claude -p` runs and SDK runs to end with `is_error: true` and exit code 1 when auto mode could not check an action. A pipeline that watches the exit code, or a program that reads `is_error`, therefore learns that an action went unchecked.

If Hana prefers that such runs not end as errors, she can opt out by setting an environment variable in the job before Claude Code starts:

```bash
export CLAUDE_CODE_DISABLE_UNCHECKED_ACTIONS_ERROR=1
```